A gardening-advice service runs on Claude Managed Agents on Amazon Bedrock, defined in Terraform. The developer wants the agent to draw on a memory store of notes about customers' gardens, and is unsure what to write for the model or how to give the agent access to the store.

With the Anthropic Terraform provider (`anthropics/anthropic`, in beta) on `platform = "bedrock"`, an agent's model is given as an inference profile ID, such as `us.anthropic.claude-sonnet-5-5`.

For the agent to use a memory store, its `tools` must include the memory toolset. The provider keys each `tools` entry by type, so the entry to add is:

```hcl
{ memory_toolset_20261030 = {} }
```

The developer takes the agent's remaining arguments from its resource page on the Terraform Registry, using only the Amazon Bedrock resource types.